Suppose an agent runs in a sandbox for one customer and calls Claude, and you can't vouch for everything that happens inside it. You want a bug or a leaked credential there to be unable to bill anyone except the customer being served. A single-tenant deployment raises the same concern. Claude Platform covers this through Linked billing, part of the Claude Platform OAuth beta: linking a customer gives you that customer's own OAuth access token, whose billing reach stops at that customer.